An entry in the organization response of the Claude Rate Limits API carries two IDs, and only one works for setting workspace limits. Inside the `group` object sits an ID that begins with `rlg_`, such as `rlg_01Hq7YkP3mZ9dTwRx4cVbN2s`; don't send that. The entry's own top-level `id` is the right choice. It goes into the last path segment of the Set Workspace Rate Limits request, named `rate_limit_id`, and such IDs differ among organizations:

```
POST /v1/organizations/workspaces/{workspace_id}/rate_limits/{rate_limit_id}
```